Two divisions of a sporting-goods company chose different clouds years ago. The division behind a gear-recommendation bot on Claude Platform runs on Azure, while the division whose staff use Claude Enterprise runs on AWS. Both want Claude's stored data encrypted with a key they hold, and each assumes its cloud might only work with the other product.

Neither needs to switch. With customer-managed encryption keys (CMEK), Anthropic encrypts certain data at rest using a key that the customer creates in its own key service. AWS KMS can hold that key for Claude Platform and for Claude Enterprise, and Azure Key Vault can hold it for the same two products. One exception applies on the AWS side: Claude Platform on AWS also uses AWS KMS but follows its own setup page. Claude Models on Google Cloud (Anthropic managed) uses Google Cloud KMS keys.